The file `results.jsonl` outranks a manifest as the basis for a reported score in `/claude-api hillclimb`, the workflow that tunes a Claude-powered app on a fixed eval. Its per-instance values are what the headline number is recomputed from. An aggregate field in a manifest is not trusted, because it can conceal a mean-versus-sum mixup or a similar aggregation error. Such an error produces a phantom result that looks exactly like a breakthrough until someone checks it by hand.